**Q: My background sessions in Claude Code are acting strangely. How do I tell whether whatever manages them is even running?**

Check with `claude daemon status`. It reports on the supervisor, the process that hosts Claude Code's background sessions, and prints four things for diagnostics: the supervisor's state, its version, its socket directory, and its worker count.

```bash
claude daemon status
```

If the supervisor isn't running, the command exits with code 1, which makes it usable in a shell check:

```bash
claude daemon status || echo "supervisor is not running"
```

For more detail, `claude daemon logs` follows the supervisor's log file at `~/.claude/daemon.log`.